`mcp-proxy`, `cloudflared` and `hello-mcp` share two traits in the `docker-compose.yaml` of the MCP tunnels quickstart on Claude Platform (research preview). None of the three services publishes a port, and each carries the same restart policy:

```yaml
restart: unless-stopped
```

Claude can still reach the sample MCP server, `hello-mcp`, through the tunnel at `https://echo.<your-tunnel-domain>/mcp`. The proxy's port 8080 and the sample server's port 9000 are not published by the Compose file.